# Troubleshooting StopFailure and Interrupt hooks in Claude Code

`StopFailure` is the Claude Code hook event for turns ended by an API error, and `Interrupt` (v2.1.335 or later) is the one for turns ended by an interrupt.

**My StopFailure hook misses overloaded responses.** The matcher filters on `error`, and HTTP `529` overloaded responses are reported as `server_error`. The remaining possible values are `rate_limit`, `authentication_failed`, `oauth_org_not_allowed`, `account_on_hold`, `billing_error`, `invalid_request`, `model_not_found`, `max_output_tokens`, `cloud_credential_error`, and `unknown`.

**A script reused from Stop prints an error instead of Claude's reply.** That is expected. `Stop` and `SubagentStop` put Claude's conversational output in `last_assistant_message`, whereas `StopFailure` puts the displayed API error there, for example `"API Error: Rate limit reached"`.

**My interrupt log has gaps.** Suppose `.claude/settings.json` contains:

```json
{"hooks": {"Interrupt": [{"matcher": "user", "hooks": [{"type": "command", "command": "jq -c '{source, reason}' >> ~/claude-interrupts.log"}]}]}}
```

Confirm it works by pressing `Esc` mid-response, which should add `{"source":"user","reason":"stop"}` to `~/claude-interrupts.log`. Then consider these causes:

- The matcher passes only `user`, meaning a person stopped the turn or the request named no sender. It skips `session` (Claude in another session) and `system` (a hook, plugin, permission check, or service, such as a PermissionRequest hook setting `interrupt` to `true`). Delete `matcher` to capture them.
- The hook is skipped while Claude Code exits and when `Ctrl+Enter` interrupts the turn by sending queued messages.
- The default `timeout` is 30 seconds, and your next prompt can be sent while the hook is still running.

**Automated stops are logged as `user`.** An Agent SDK `interrupt()` call doesn't identify its sender, so it falls under `user`.